A support team hands work over between shifts. Amira starts researching a customer problem with Claude in her own browser, goes home, and the next person has no idea what was asked or how far it got. They have been pasting summaries into Slack by hand.

Channel tagging in Claude Tag solves the handoff. Claude Tag brings Claude into Slack and is in beta on the Team and Enterprise plans. When Amira tags @Claude in the team's channel, Claude works through the task while the entire exchange remains visible to every person in that channel. All of them are working with the same Claude, so a colleague on the next shift can redirect it or continue from the point where it left off. Amira should keep in mind that whatever she writes there is seen by the whole channel.